Ten model IDs support turning off thinking, a stable Claude Platform feature for answers with no up-front thinking:

- Opus: `claude-opus-5`, `claude-opus-4-8`, `claude-opus-4-7`, `claude-opus-4-6`, `claude-opus-4-5-20251101`
- Sonnet: `claude-sonnet-5-5`, `claude-sonnet-5`, `claude-sonnet-4-6`
- Haiku: `claude-haiku-5-5`, `claude-haiku-4-5-20251001`

The feature is ZDR eligible, with restrictions that apply to Covered Models.